The `download` method on `client.files` in the Anthropic Python SDK has an eligibility rule based on who created the file. It retrieves files from the Claude Files API only when the code execution tool or skills produced them. User-uploaded files are excluded, so an ID that came back from `client.files.upload` is not a valid target.

```python
file_content = client.files.download("file_011CNha8iCJcU1wXNR6q4V8w")
```

The Files API is out of beta and takes no beta header with SDK 0.124.0 or later. Amazon Bedrock and Google Vertex AI do not offer it.